**Newbie here! A coworker keeps saying we should "turn on sandboxing" before we use Claude Code more widely. What does that actually isolate?**

Sandboxing in Claude Code isolates two things, the filesystem and the network, and it does so at the operating system (OS) level. So when you need OS-level isolation of files and network access for Claude Code, sandboxing is the feature to look at. It is a distinct control from permissions: the Claude Academy AI-native SDLC playbook lists the two separately among the controls a platform team sets up, with permissions first and sandboxing next in its rough rollout order, followed by hooks.